**My PR number seems to vanish when I pass it to `--worktree`**

I typed `claude --worktree #1234` to start Claude Code on a pull request, and it acted as if I hadn't given a number. What did I miss?

Quotes. A shell can read `#` as the beginning of a comment, in which case the number never reaches Claude Code. Wrap the argument:

```bash
claude --worktree "#1234"
```

Quoted this way, the value arrives intact. Claude Code treats it as a pull request or merge request number, fetches that change's head commit from `origin`, and creates the worktree, a separate working directory with its own branch, at `.claude/worktrees/pr-1234`.